In its worked example, the social-content-engine skill from Anthropic's small-business plugin has Claude restate how the calendar rows divide before going further, then ask the owner to lock the calendar. For the sample company Okonkwo Mechanical, the message is:

```
Six rows go through Canva. One row is a repurpose of the Jul 8 design, so
it costs no generation. One row is text-only email. Good to lock this?
```

The repurposed row is the Jul 8 Instagram design reused for Facebook at 1200×630.